At the end of the quarter, an engineering director named Kwame has two questions that he cannot answer from his current setup. A configuration file was rewritten by an AI agent, and he wants to know the reasoning behind the edit. Finance has also asked him how much the mobile group spent on AI compared with the platform group.

Both questions fall under what Kilo by Anaconda, an AI coding agent powered by Claude, calls "Audit and cost control" in its Claude marketplace listing. For the first, the listing says users can see what the agent changed and why. For the second, it says spend can be tracked by team. If both groups worked in Kilo by Anaconda, those are the two features that the listing offers Kwame for tracing the edit and splitting the cost.